A data engineer wants to hand off several jobs to coding agents and return to her own work, stepping in only when one of them has a question for her. Agent view in Claude Code, introduced by Anthropic on May 11, 2026, supports that way of working. She can kick off new agents, send them to the background, and jump in only when Claude needs her. A glance at the view sorts her agents into three states: waiting on her, still working, or done. Because those states are visible together, Anthropic says, a user can steer many agents at once. She opens the view with `claude agents` and gives her attention to whichever agents are waiting.